**Is Claude on in this Slack channel?**

Stored Claude Tag values can't answer this question reliably. A channel may inherit the setting, and an inherited setting shows as `null` in JSON when only stored values are returned. Read what applies in the channel instead. The stored-only view is what Get Slack Channel gives for a looked-up `slch_` ID when the request lacks `include_inherited` (`IncludeInherited` in C# and Go, `includeInherited` in Java and PHP). The Claude Tag API is a beta available to Claude Enterprise organizations only.